The Files API, Claude Platform's way of uploading a file and citing it by `file_id` in Messages API requests, is absent from two cloud platforms: Amazon Bedrock and Google Vertex AI. Leaving beta did not change this. An application that reaches Claude through either of those services cannot upload to the Files API, and it cannot build its prompts around stored file IDs.